**Q: Survey answers come into our app as free text, and we want each one to land in a bucket that a script can handle automatically. What on Claude Platform is meant for that?**

Structured outputs. You describe the answer you want as a JSON schema, which is a machine-readable definition of field names and types, and you send that schema along with the request to the Claude API. Claude's response then follows the schema. For your surveys, the schema could contain a `category` field, and your script reads that field and decides what happens next. Sorting content such as customer feedback into categories that code can act on is exactly the kind of job the feature serves. Structured outputs are a stable feature and work on supported models such as `claude-opus-5-6`.